**How much text fits in one Voyage embeddings request**

At most 128 texts can go in a single list, and together they may total no more than 320K tokens with `voyage-2` or 120K tokens with `voyage-code-2`. The Claude Cookbooks embeddings guide from Anthropic introduces these Voyage AI figures with the word "Currently," so they reflect the time of writing. They apply whether the list is passed as `input` in an HTTP request or as `texts` to the Python `embed()` method.